A root-level authorization server, meaning one with no path such as the example `https://auth.example.com/`, gets a two-step discovery sequence in Claude.ai. This holds when a Model Context Protocol (MCP) server's Protected Resource Metadata (PRM) returns that kind of URL. A draft announcement in Anthropic's anthropics/claude-ai-mcp repository lists the URLs in this order:

1. `https://auth.example.com/.well-known/oauth-authorization-server`
2. `https://auth.example.com/.well-known/openid-configuration`